**Q: I assume software, not people, sorted all those Claude Cowork sessions into categories. How much should I trust the labels?**

Your assumption is correct. In Anthropic's May 2026 study of Claude Cowork usage, an automated system applied the category labels, and no human reviewer assigned them. Anthropic itself warned that any classifier could have errors. It also flagged ambiguity: when a session could plausibly fit more than one category, the result depended on the definitions in the study's 20-category taxonomy of work. Anthropic pointed to the taxonomy's granularity as the place where those definitions most affect interpretation. For instance, marketing, finance, and HR had no categories of their own and were best represented by "business process and operations."